**Q: First prompt in tres-wallets-upload?**

Step 0 asks what kind of wallet to add. The tres-wallets-upload skill, from the TRES Finance plugin for Claude Code, tells Claude to do this before anything else, using the `ask_user_input_v0` tool with a single-select question:

```
question: "What would you like to add to Tres?"
options:
  - "On-Chain Wallets (Ethereum, Solana, Bitcoin, etc.)"
  - "Exchange Accounts (Binance, Coinbase, Kraken, etc.)"
type: single_select
```

Choosing on-chain wallets sends the conversation to the on-chain flow, which begins at Step OC-1. Choosing exchange accounts leads to the exchange flow, which begins at Step EX-1.